**Choosing which channels get in**

Ahmed leads IT at a construction firm where Claude works in many Slack channels, but only the estimating channel should reach Google Cloud. He needs a rule on his workload identity provider that expresses this.

In a Claude Tag Google Cloud identity connection, the attribute condition decides which agents (Claude's identity in one Slack channel) are accepted. For one agent:

```text
assertion.sub == "<full subject>"
```

For several agents, he joins one such comparison per agent with CEL's or operator. For every agent in the organization:

```text
assertion.sub.startsWith("wimse://identity.anthropic.com/org/<your organization ID>/agent/")
```

Listing exact subjects is the strongest form, so Ahmed uses the first. The prefix form is the minimum and admits every agent in the organization to the pool, though IAM roles can still be granted only to individual agents' `principal://` members.